A site reliability engineer wrote a script that prints a line of project details for Claude Code to display during a session. It looks fine on a wide monitor, but in a narrow split pane the text is too long, and the script has no idea how much room it has.

Since version 2.1.153, Claude Code passes two environment variables, `COLUMNS` and `LINES`, to status line commands. A status line command is the script whose output Claude Code shows as the status line. The variables were added so that scripts can size their output to the terminal width.

The engineer reads `COLUMNS` in the script and picks a shorter form when space is tight:

```bash
if [ "$COLUMNS" -lt 80 ]; then
  echo "main"
else
  echo "branch: main | project: billing-service"
fi
```